Moving a warehouse label-translation tool to a new server, a developer finds Claude settings written as properties in the C# code and wants them in environment variables instead. She needs to know which variable matches which property, and what applies when one is left unset.

The Anthropic C# SDK pairs three `AnthropicClient` properties with three variables:

| Property | Environment variable | Default value |
| --- | --- | --- |
| `ApiKey` | `ANTHROPIC_API_KEY` | None |
| `AuthToken` | `ANTHROPIC_AUTH_TOKEN` | None |
| `BaseUrl` | `ANTHROPIC_BASE_URL` | `"https://api.anthropic.com"` |

`BaseUrl` is the only one with a default, so she can skip `ANTHROPIC_BASE_URL` if `https://api.anthropic.com` is the address she wants. The two credential settings start empty. Her tool uses a Developer API key, which belongs in `ANTHROPIC_API_KEY`; an access token would go in `ANTHROPIC_AUTH_TOKEN`. With the variable set, `AnthropicClient client = new();` picks it up.